Priya maintains an internal gateway at a logistics company and is planning next year's roadmap. She wants a single list of Model Context Protocol (MCP) features that are on their way out, so she can avoid reading every chapter of the specification looking for warnings.

The MCP specification keeps a Deprecated Features registry for this purpose. It lists every feature currently in the Deprecated state under the feature lifecycle and deprecation policy, which is SEP-2596. For each feature it gives the deprecating proposal, the revision that deprecated it, a migration path and an earliest removal.

The registry is a derived view, kept consistent with other records. The normative records are the per-feature deprecation notices and the changelog entries. Priya can scan the registry to build her list, then cite the individual notice or changelog entry when she needs the authoritative wording.